**I'm assuming that to ask Claude about our Meridian deals I still have to export a spreadsheet first and paste it into the chat. Is that how the Meridian AI plugin works?**

No. According to its Claude marketplace listing, the Meridian AI plugin gives you access to Meridian data directly from Claude, "without spreadsheet exports or copy/pasting context." The export-and-paste step is exactly what it says you can skip. The listing names five kinds of information that you can query this way: deal history, IC decisions, relationships, documents and reports. So if you wanted to look back at a past deal or find an IC decision, you would put the question to Claude and let the plugin query Meridian, instead of assembling the material by hand.